An engineering lead is stuck between three options for a retail assistant: call the model directly, let an SDK run the loop, or use a hosted agent. He worries that picking one now means rewriting everything if the team changes its mind.

In the `anthropics/commerce-agents` repository (Claude Commerce Agents), each agent is defined once, and that definition consists of its prompt, skills, tool contracts and gates. The same definition runs on the Messages API, on the Claude Agent SDK and on Managed Agents, Anthropic's hosted option. To see this before committing, he can try the four runnable verticals, which are example businesses in retail, travel, telecom and entertainment. Each of them shows both the shopping agent and the merchant agent working over the same libraries.